**Where a CLAUDE.md file warns about quirks and pitfalls**

Some project knowledge is hard to spot: a step that must come before another, a mistake people commonly make, or a hidden behavior that causes trouble. A CLAUDE.md file can collect such warnings as bullets in one place:

```markdown
- <non-obvious thing that causes issues>
- <ordering dependency or prerequisite>
- <common mistake to avoid>
```

The heading for this list is `## Gotchas`, according to the `templates.md` reference of the claude-md-improver skill, which belongs to the claude-md-management plugin in Anthropic's claude-plugins-official repository.